To tell reliably that a Claude API message thread has hit its compaction trigger, inspect the response content, not just the stop reason. Under beta threshold compaction with the `compact_20260112` edit, the request halts at the trigger whether or not a summary gets written, and the API keeps nothing from that request. If safeguards blocked the summary, `stop_reason` reads `"refusal"`; otherwise it reads `"compaction"`. A check for only one value can miss the event. The dependable signal is the `compaction` block, whose `content` is `null` when no summary exists.